**`BetaManagedAgentsMemoryVersion`**

`BetaManagedAgentsMemoryVersion` is the Claude API's beta object for a memory version. Each one is a single entry in the history of a memory kept in a memory store, and it records exactly one change together with who made that change. Versions accumulate one at a time: every change to a memory adds one new version. The Retrieve a Memory Version endpoint returns this object.